**Getting a legal hold matter's files from Zoom Team Chat**

Seeing which files belong to a given legal hold matter, and then fetching them, uses two separate Zoom Team Chat API requests. Each one identifies the matter through the `{matterId}` path parameter.

```
GET /chat/legalhold/matters/{matterId}/files
GET /chat/legalhold/matters/{matterId}/files/download
```

The path ending in `/files` returns the list and carries the operation ID `listLegalHoldFiles`. Downloading happens at the path ending in `/files/download`, which the Zoom plugin's Team Chat reference names `downloadLegalHoldFiles`.